Rafael has decided which model should review Claude's actions at his hotel group, but the properties get their settings in different ways.

In Claude Desktop on 3P, he sets `autoModeClassifierModel`, which chooses the model for Auto mode's built-in safety check in tasks and Code sessions, wherever devices get their configuration. With an MDM profile or bootstrap server, he adds the key to the profile or to the server's response. In the in-app configuration window, he enters the model's ID in the **Auto mode classifier model** field under **Capabilities**. In the Enterprise Admin Console, he opens **Organization settings**, goes to the **Capabilities** page under **Desktop 3P**, enters the ID in the **Auto mode classifier model** field, and clicks **Save changes**. A device on the console's configuration ignores the key from the other sources.